At a furniture retailer, an agent hands unusual refund requests to a supervisor for approval. Marisol built it as one process that listens to the agent's events and waits. It worked on her laptop, but supervisors take hours, and a restart during a deploy breaks the flow. This is the known limit of streaming in Claude Managed Agents: it is convenient in development because everything happens in one process, yet it holds an HTTP connection open while a human reviews, which doesn't scale and doesn't survive process restarts.

The production pattern is a webhook on `session.status_idled`, registered in the Console under Settings → Webhooks. When it fires, Marisol's server inspects the session's events and puts any pending escalation before a supervisor. The session sits idle until the server posts a `user.custom_tool_result` event, and no long-lived connection is held on her side.